# Design note: running an ORM migration as a Claude Code project

**Problem.** Moving an app off a deprecated ORM is larger than a single session. Early decisions have to carry into later work, and new bugs and requirements will show up partway through.

**Approach.** Run the migration in a project. In Claude Code, a project is one continuing conversation in which you tell Claude what needs doing and it starts a thread per task. Those threads are parallel cloud sessions with shared repositories, instructions, and memory. The feature is in public beta on Pro, Max, Ultra, Team, and Enterprise plans.

**Why the shape fits.**

- *Splitting.* A request such as "Move the app off the deprecated ORM" divides into threads that each take a part. A build request such as "Build what `docs/spec.md` describes" divides the same way.
- *Carrying decisions forward.* Decisions you ask Claude to remember early on reach the cloud threads that start later, so ask explicitly when one matters.
- *Absorbing surprises.* Spec changes and bugs found mid-build go into the same conversation. For a pasted bug report, stack trace, or task list, Claude opens a thread for each piece of work or passes it to the thread already covering that area. Quick questions get answered in place.

**A related pattern.** Memory is also why projects suit an area you keep feeding, such as the bugs, stack traces, and review requests for one service. A pitfall you tell Claude to remember after one fix sits in project memory when the next fix comes up.